**Archive vs. delete in Claude Managed Agents: same event for both, right?**

No, they emit different events. Archiving a session in Claude Managed Agents (beta) produces `session.status_terminated`. That event also fires when a session ends through an unrecoverable error, so it has two possible causes, and the type alone doesn't tell you which one applied.

Deleting a session produces `session.deleted`. This event ends any active event stream, and the session emits nothing further afterward. A client that handles both operations needs a branch for each type, and the `session.deleted` branch should treat the closed stream as expected and stop waiting for more events from that session.